**February 16, 2027 for gateway operators**

February 16, 2027 is when Claude Code's own classifier requests end. These are the requests Claude Code can send itself when auto mode's server-side checks don't reach a session. Operators who debug those server-side checks behind an LLM gateway should fix what they find before that date. While debugging, restart Claude Code after each change, then check again by reading the **Auto mode server** row in `/status`.